**I'm releasing my first project under the GPL. Where do the license notices actually go?**

The appendix of the GNU General Public License v3.0, titled "How to Apply These Terms to Your New Programs", says it is safest to attach the notices to the start of each source file, because that most effectively states the exclusion of warranty. At a minimum, each file should carry the "copyright" line and a pointer to where the full notice is found. The appendix also tells authors to add information on how to contact them by electronic and paper mail. This guidance is reproduced in THIRD_PARTY_NOTICES.md in Anthropic's anthropics/skills repository, which includes the GPLv3 text because it lists FFmpeg 7.0.2 under that license.